**Q: I'm new to this company. How does Impel's marketing chief connect using Claude internally with what Impel sells?**

Rob Murphy, Impel's CMO, sees the internal Claude effort as a mirror of Impel's own pitch to dealers. In Anthropic's Impel customer story he says, "Our entire business is about bringing highly specialized vertical AI solutions to dealers and OEMs." Vertical AI here means AI specialized for one industry, and OEMs are the vehicle manufacturers. Murphy's claim is that Impel got internally what it gives its customers: "The things we've done with Anthropic's models and tools have delivered the same impact that we have with dealers: making the employee experience better, driving business results, and improving relationships with our customers."